**Following one vault ID through a Java application**

A `vlt_` string appears at several points in a Claude Managed Agents program, and tracing it shows how vaults fit with agents and sessions. A vault is the store for credentials that MCP (Model Context Protocol) servers require. The calls below belong to the Java SDK's `client.beta()` namespace.

The ID originates at creation. Given a display name, `create` returns a vault whose `id()` looks like `vlt_01ABC...`:

```java
var vault = client.beta().vaults().create(VaultCreateParams.builder()
    .displayName("Alice")
    .build());
```

It does not appear on the agent. An agent such as this GitHub assistant lists its MCP server by name and URL, with no auth attached:

```java
var agent = client.beta().agents().create(AgentCreateParams.builder()
    .name("GitHub Assistant")
    .model(BetaManagedAgentsModel.of("claude-opus-5-6"))
    .addMcpServer(BetaManagedAgentsUrlMcpServerParams.builder()
        .name("github")
        .url("https://api.githubcopilot.com/mcp/")
        .build())
    .addTool(BetaManagedAgentsMcpToolsetParams.builder()
        .mcpServerName("github")
        .build())
    .build());
```

Agents are persistent, so this call belongs in setup and its ID is stored for reuse.

The vault ID surfaces again when a session starts. Once the vault holds a credential for `https://api.githubcopilot.com/mcp/`, the session brings it in with `.addVaultId(vault.id())` on `SessionCreateParams`. A session can attach one vault or several.

Its final use in this walk-through is archiving, where the ID is the only argument:

```java
client.beta().vaults().archive(vault.id());
```